An administrator whose browser session is about to end in the Claude for Government Admin Console or account pages gets advance notice, thanks to a warning introduced in release 2026.11.24.1. If the session does end, a fresh sign-in leads back to the same page. When the idle timeout is close, the warning includes a button labeled **Stay signed in**.